**MCPB (MCP Bundles) in the desktop extension workflow**

MCPB, short for MCP Bundles, packages a local Model Context Protocol server as a desktop extension that runs on a device inside Claude Desktop. Bundling is the second of four stages for an extension author:

1. Build the MCP server.
2. Bundle it with MCPB.
3. Test it locally.
4. Deploy it to the organization.

The MCPB documentation is at github.com/modelcontextprotocol/mcpb.